**Are the Claude SWE-bench Pro dollar figures back-of-envelope math, or do they reflect how an account is really metered?**

They follow real metering, with one exception. On its subset of SWE-bench Pro, a coding benchmark, Anthropic took the usage records from the runs themselves, priced them as a customer's organization is metered, and checked the result against a customer ledger. Prompt caching is built into that pricing: for each request, the prior prompt counts as a cache read, and the new tokens count as a 5-minute cache write.

Claude Fable 5.2 is the exception. The same metering was applied to the token totals of each whole attempt instead of to each request separately, so the Claude Fable 5.2 costs are estimates.